# Code review: the reference Node.js handler for a Claude Desktop bootstrap server

A bootstrap server returns a user's Claude Desktop configuration as JSON. This JavaScript handler does so for Microsoft Entra ID tokens, using the `jose` library.

```js
import { createRemoteJWKSet, jwtVerify } from "jose";

const TENANT = process.env.ENTRA_TENANT;
const CLIENT_ID = process.env.CLIENT_ID;
const JWKS = createRemoteJWKSet(
  new URL(`https://login.microsoftonline.com/${TENANT}/discovery/v2.0/keys`),
);

const BASE = {
  inferenceProvider: "gateway",
  inferenceGatewayBaseUrl: "https://YOUR_GATEWAY_HOST",
  inferenceGatewayAuthScheme: "bearer",
};
const PROFILES = {
  default: { ...BASE, inferenceModels: ["claude-sonnet-5"] },
  power: {
    ...BASE,
    inferenceModels: ["claude-opus-5", "claude-sonnet-5"],
    allowedEgressHosts: ["pypi.org", "registry.npmjs.org"],
  },
};
const ENTITLED_ROLES = new Set(["cowork-user", "cowork-power-user"]);

export async function handleBootstrap(req, res) {
  res.set("Cache-Control", "no-store");
  const token = (req.headers.authorization ?? "").replace(/^Bearer /, "");
  let payload;
  try {
    ({ payload } = await jwtVerify(token, JWKS, {
      issuer: `https://login.microsoftonline.com/${TENANT}/v2.0`,
      audience: CLIENT_ID,
      algorithms: ["RS256"],
    }));
  } catch {
    return res.status(401).json({ error: "invalid_token" });
  }
  const roles = payload.roles ?? [];
  if (!roles.some((r) => ENTITLED_ROLES.has(r))) {
    return res.status(403).json({ error: "not_entitled" });
  }
  const profile = roles.includes("cowork-power-user")
    ? PROFILES.power
    : PROFILES.default;
  return res
    .status(200)
    .json({ ...profile, expiresAt: Date.now() + 3600_000 });
}
```

**Caching header.** The first statement sets `Cache-Control: no-store`, and it must stay. If it were removed, a reverse proxy or CDN in the path might store one user's credentials and hand them to the next user.

**Authentication.** `createRemoteJWKSet` points at the tenant's v2.0 signing keys. `jwtVerify` checks the token against them, requires the v2.0 issuer and an audience equal to `CLIENT_ID`, and allows only `RS256`. Any failure produces `401` with `invalid_token`.

**Authorization.** A valid token is not enough. The caller's `roles` must include `cowork-user` or `cowork-power-user`; otherwise the answer is `403` with `not_entitled`.

**Profile selection.** Both profiles spread `BASE`, so they share the gateway provider, base URL and `bearer` auth scheme. The `default` profile lists only `claude-sonnet-5`. The `power` profile, chosen for callers holding `cowork-power-user`, lists `claude-opus-5` and `claude-sonnet-5` and adds `pypi.org` and `registry.npmjs.org` as `allowedEgressHosts`.

**Response.** Entitled callers get `200` with the profile's keys and an `expiresAt` of `Date.now() + 3600_000`, one hour ahead.